The company behind a hiking-maps app calls Claude for trail summaries and runs no agents. Its developer creates workspaces by hand, hard-codes a list of models, and wants all of this in Terraform. The app runs on Claude Platform on AWS today and may add Claude Models on Google Cloud (Anthropic managed).

On either platform, the Anthropic Terraform provider can use these types apart from its Managed Agents resources:

* `anthropic_workspace` and `anthropic_beta_workspace`
* `anthropic_telemetry_destination` and `anthropic_beta_telemetry_destination`
* `anthropic_external_key`
* `anthropic_compliance_settings`
* The `anthropic_models` data source

The `beta_` types call a beta API. Two more data sources, `anthropic_rate_limits` and `anthropic_workspace_rate_limits`, are listed for Google Cloud and not for AWS, so he keeps them out of the AWS configuration. On both clouds, the workspace named by the provider block's `workspace_id` must exist before `terraform plan`.